**Permanent loss of a channel's Claude Tag data**

Seven kinds of Claude Tag data disappear for good when a channel is removed: settings, bundle attachments, sessions, transcripts, memory, routines, and artifacts. There is no way to reverse the removal. Slack's side is untouched, so the Slack channel itself stays as it was. The operation that causes this is the remove-channel request, `DELETE /slack_channels/{id}`, in the beta Claude Tag API for Claude Enterprise organizations. If the goal is only to keep Claude out of the channel, set `enabled` to `false` instead.